**Q: I pushed an update to the Git repo behind one of our organization's plugins, but members still seem to have the old one. Is the sync broken?**

It may just be waiting for its content scan. On December 18, 2026, Anthropic announced that Git-synced updates to organization-owned plugins can wait for that scan while members keep the version they already have. The change reaches organizations gradually, so yours may have received it at a different time than others. The practical result is that the newest version of a plugin is not always the served version, meaning the one members have. Update any Plugins API code that treats the newest version as served.